**Why agentic tasks run out of context**

Many tool calls, or simply a very long conversation, use up a Claude agent's token context window fast. Long-running agentic tasks can therefore often go over their context limits. Hitting the limit is one concern, and performance degradation and context rot are two more that managing context helps to avoid. The Claude Cookbook took up this problem on November 24, 2025 with a recipe built on the Anthropic Python SDK. Its remedy, which replaces the accumulated history with a summary, is named automatic context compaction.